**Word, Excel, PowerPoint and PDF uploads: where their labels appear**

When a member uploads a Word, Excel, PowerPoint, or PDF file to a Claude chat or project, that file may carry a Microsoft Purview sensitivity label, for instance Confidential. For eligible Claude Enterprise organizations, a beta that Anthropic listed in the Claude changelog on Dec 9, 2026 makes the labels of those uploads visible. The tool that shows them is the Compliance API.